**I set `MCP_DISCOVERY_CACHE=1` in my cloud environment's variables. That caches the tool lists of all my MCP servers across restarts, right?**

Only your connectors' tool lists, since Claude Code 2.1.285. For cloud sessions, that release changed what the setting does when it is placed in the cloud environment's variables rather than in a settings file:

```
MCP_DISCOVERY_CACHE=1
```

In that case it reuses your connectors' tool lists after a session restart. Other MCP servers are no longer cached, and they connect at startup. The change described in the 2.1.285 changelog depends on where the variable is set, so it covers the environment's variables specifically.